`GET /rest/agile/1.0/board` lists boards in Jira Cloud's Agile API, filtered by `projectKeyOrId`, `name` and `type`, where `type` is `scrum`, `kanban` or `simple`. Under a board's ID, the `sprint` path lists sprints by `state` (`active`, `future` or `closed`), and the `configuration` path returns the column mapping, estimation field, swimlanes and filter. These endpoints are described in the jira-api skill of Anthropic's claude-tag-plugins repository.

```
GET /rest/agile/1.0/board?projectKeyOrId=PROJ&type=scrum
GET /rest/agile/1.0/board/{id}/sprint?state=active
GET /rest/agile/1.0/board/{id}/configuration
```